# Self-review checklist: who can see and change what

Use these four checks on a configuration that runs the Anthropic Terraform provider (`anthropics/anthropic`) against Claude Platform.

**1. Who can read state?**
Pass if the pipeline that applies the configuration is the sole reader. State should sit in a remote backend that encrypts it, keeps versions, logs access, controls access and supports locking.

**2. What do saved plans contain?**
A saved plan stores the value of any variable not declared ephemeral. Find each variable that supplies a write-only argument (a name ending in `_wo`, such as `headers_wo` on `anthropic_beta_telemetry_destination`) and confirm its declaration:

```hcl
variable "telemetry_api_key" {
  type      = string
  ephemeral = true
}
```

Pass if all such variables are ephemeral, and if saved plans and any state or plan artifacts in CI are handled as secrets.

**3. Are debug logs read before they leave the team?**
A log produced with `TF_LOG_PROVIDER=DEBUG` has the provider's credentials and schema-sensitive fields redacted in its API requests and responses. An error message, or a field that the schema doesn't flag as sensitive, can still hold a secret. Pass if someone inspects each log before sharing it.

**4. Would you notice a federation rule enabled in another workspace?**
The command that surfaces this change is:

```bash
terraform plan -refresh-only
```

Pass if it runs on the same schedule as the regular `terraform plan`. It reports the rule only when no `terraform apply` has run since someone enabled it.